**Guest messages in languages a host cannot read**

Ingrid manages a small mountain hostel. Booking questions arrive in many languages, and she has been getting by with a phrasebook and guesswork. She wants to read what guests send and post the house rules in several languages.

Translation is one of the uses of Claude, Anthropic's AI assistant. Claude knows more than a dozen languages and can translate between them. Ingrid can give Claude a guest's message and ask, "Translate this into English," or supply her house rules and name the language she wants them in.

One caution applies: Claude translates with varying degrees of success, so the results are not equally strong in every language. English is the language Claude is best at, and the reason is its training data. Ingrid should keep that unevenness in mind when she decides how far to rely on a given translation.